**Q: I administered the standalone Claude Science app for our organization. Do my settings carry over now that it's part of Claude?**

Not all of them. You no longer manage a separate app, and members use Claude Science (beta) in the same place as their other work in Claude. Some settings from the standalone app don't carry over, so review your Claude settings before turning it on. Certain features, like searching scientific databases and connecting to remote compute, may not be available for your organization.

The standard path begins with two steps: turning on **Chat and Cowork unified**, then selecting **Set up** in **Organization settings > Claude Science**. Organizations with zero data retention for Claude Code follow separate steps in place of those two, and organizations with HIPAA compliance enabled start with their own steps.